**Q: I've been going through what Claude can touch in our Breezing account beyond syncing and reports. What tools does the connector have for companies, contacts, assets and issues?**

The connector for Breezing, the crypto accounting software, includes eleven tools across those four groups:

- Companies: `companies_list`, `company_get`, `company_update`
- Contacts: `contacts_create`, `contacts_get`, `contacts_list`, `contacts_update`
- Assets: `assets_list`, `assets_update`
- Issues: `active_issues_list`, `active_issues_refresh`

Note the naming: the company list tool uses the plural `companies_`, while the get and update tools use the singular `company_`. None of these is a delete tool, because the connector never deletes records and destructive actions stay in the Breezing dashboard.